To let Claude proceed with fewer approval prompts under the HIPAA configuration, Claude Enterprise members have two options that the Business Associate Agreement (BAA) covers. In Cowork, an Owner must first switch on "Automatically approve" mode under **Organization settings > Capabilities**. In the Claude Code terminal and the Code tab of Claude Desktop, bypass permissions mode works unless managed settings disable it. Covered means only that the BAA applies; allowing bypass permissions mode is the organization's own decision. The Cowork mode named "Skip all approvals" is off, and no setting enables it.